An outsourced accountant wants a bug report about the TRES Finance plugin for Claude Code to show which organization it came from, and he asks how that name is found. Step 1 (Identify Submitter) of the plugin's feedback skill, `tres-request-skill-update`, handles it. The skill tells Claude to call `get_viewer`, a tool of the TRES MCP, with no arguments, and to extract the organization name from the response.

A failed call does not end the flow. In that case the skill says to use `"Unknown org"` as the submitter and continue. At the end of Step 1, Claude is to tell the user: "You're connected as {orgName}. What feedback would you like to share?", with the organization name filled in.